A developer who wants to begin using remote MCP servers with Claude Code, connecting it to outside tools and data sources without managing local servers, was given two places to go in Anthropic's announcement of June 18, 2025. For getting started, Anthropic pointed to the documentation. For finding servers to connect, it invited users to explore its MCP directory, where recommended servers are listed.